After a refactor, a meeting-notes app written in TypeScript stopped showing its "connection lost" notice when the network died mid-answer. The change had replaced `client.messages.stream()` with a request using `stream: true`, and the handler still looked for `AnthropicError`.

In the Claude TypeScript SDK, the error for a connection that drops in mid-stream depends on how the stream was started. From `client.messages.stream()`, it arrives as `AnthropicError`. With `stream: true`, the code has to catch the runtime's own error, such as `TypeError`. `APIError` does not catch a dropped stream in either style.

The team has two fixes. It can return to `client.messages.stream()` and keep the `AnthropicError` check, or it can keep `stream: true` and change the handler to catch the runtime's error.